**Agent passed its evals. What's the production setup checklist?**

Step 09 of Anthropic's forward deployed engineering (FDE) playbook begins once the agent clears the bar on the golden dataset, its set of real test cases. The internal build team then:

- deploys the MCP servers, containers and agent runtime to production;
- repoints each tool at production systems of record with production credentials;
- integrates surrounding systems, such as ticketing or document stores;
- implements the trigger workflow that starts the agent;
- deploys the agent UI;
- implements the identity, access controls and entitlements agreed in the acceptance criteria.

The playbook then recommends a production smoke test to confirm that the agent reaches every tool and can complete a case.